An enterprise agent needs somewhere to run, which is usually a sandboxed container, as well as an agent harness and infrastructure for starting and managing runs. Anthropic recommends requesting these in the project's first week from the platform and security teams that typically own them, noting that the sandbox and its outbound network access go through a security review that can cause delay. The article "Don't let infrastructure slow down your agent build" labels this request the agent runtime.